**Q: Quick orientation, please: how is the Claude Enterprise Plugins API laid out, and which URL prefixes will my client be calling?**

It has 18 endpoints grouped into five resources, under two prefixes.

Four resources sit under `/v1/organizations/plugins`:

- **Plugins** (5 endpoints): list, upload, look up, choose the served version, delete.
- **Plugin versions** (4): history, upload, look up, download files.
- **Installation settings** (3): who can use an organization-owned plugin.
- **Shares** (1): who a member has shared their own plugin with, read-only.

The fifth, **plugin marketplaces** (5 endpoints), sits under `/v1/organizations/plugin_marketplaces`. It covers finding a marketplace, setting the default installation setting for its plugins, and checking marketplace content before you connect it. All 18 endpoints require an Enterprise Admin API key.